**Which version of the Zoom macOS Meeting SDK was the Zoom plugin's versioning guidance written against?**

The observed local SDK package was `v6.7.6.75900`. That number appears in the macOS versioning and compatibility reference of the Zoom plugin, a partner-built Claude plugin for planning, building and debugging Zoom integrations, which lives in Anthropic's knowledge-work-plugins GitHub repository. The reference also names its documentation baseline: the macOS Meeting SDK docs tree that was current at the time it was crawled. Both are observations from the moment the reference was put together, so `v6.7.6.75900` describes the package that was on hand locally then, and the docs baseline describes the documentation as it was captured in that crawl.